**Seeing the cost and usage of Claude Code skills**

Deciding which skills to switch off is easier with the context cost and usage frequency of each one in front of you. Claude Code v2.1.252 or later produces those figures when you run `/skill-doctor`, except in sessions that skip feature-flag fetching or over a Remote Control connection. Where the results appear depends on how the session runs. Interactive sessions show them in the `/plugin` manager, under the **Stats** tab, while a non-interactive run started with `-p` receives them as printed text.